**Security briefing: Claude Code hooks**

**The exposure.** Hooks are commands that Claude Code runs automatically when session events occur. They execute arbitrary shell commands, and they do so with the user's own permissions.

**The built-in safeguard.** A direct edit to a hook configuration file does not take effect until it has been reviewed in the `/hooks` menu. This review prevents malicious code from silently adding hooks to a configuration.

**The limit of that safeguard.** Review controls which hooks become active, not what they may do afterward. A hook that the user configures and approves executes at the user's permission level.

**Recommended practices.** The claude.com article "Claude Code power user customization: How to configure hooks" (December 11, 2025) advises considering the risks before running any commands in an environment and suggests four habits for hook commands:

1. Validate and sanitize the inputs that arrive on stdin.
2. Quote shell variables to prevent injection.
3. Use absolute paths for scripts.
4. Avoid processing sensitive files such as `.env` or credentials.

The article's formatter command, as written in the JSON settings, wraps its variable in escaped quotes:

```json
"command": "prettier --write \"$CLAUDE_TOOL_INPUT_FILE_PATH\""
```

**A related control.** The settings files that define hooks also accept granular permissions for Claude's actions at the project, user or local level. Those permissions can block any modification of sensitive files, or can explicitly allow Claude to read all files in a directory so that each read needs no separate approval.